**Replacing a notes field in a restaurant stock helper**

"Why did it order more flour?" a kitchen manager asks on Tuesday's second message. The developer of this restaurant supply agent has been asking Claude to write its rationale into a scratch note after every lookup, then pasting the note into the next message.

On the Claude API, thinking addresses both halves of that workaround. An agent built with thinking can reason between tool calls, for example after checking pantry counts and before checking a supplier's price. It can also keep its reasoning from one turn of the conversation to the next, which is the job the scratch note was doing.

The closest model to follow is Anthropic's thinking example "Build an agent that thinks across tool calls." It builds a small inventory agent that reasons between tool calls and carries that reasoning across turns.